**Tool call frames share the prompt's verdict rules**

The tool call frame is the kind of Inference hooks request that asks an AI security server to rule on tool calls. Inference hooks are available only to Claude Enterprise organizations. The server replies with the verdict body it uses for a prompt, under identical rules. On `allow`, the tool calls run and the response carries on. On `deny`, every one of the calls is stopped, and the response ends with the error that a denied prompt produces, `deny_reason` included. Any text delivered ahead of the first tool call isn't taken back.